`speed: "fast"` on `/v1/messages` has no effect on whether zero data retention (ZDR) applies. The setting turns on fast mode, which is the same Claude Messages API endpoint with faster inference, so ZDR applies regardless of the speed chosen. Fast mode is ZDR eligible, and restrictions apply to Covered Models. In the Python SDK, a fast mode request to Claude Opus 5.5 looks like this:

```python
client = anthropic.Anthropic()

response = client.messages.create(
    model="claude-opus-5-5",
    max_tokens=1024,
    speed="fast",
    messages=[{"role": "user", "content": "Hello"}],
)
```